**Error Messages (plugin-dev, mcp-integration)**

"Error Messages" is a best-practice comparison in the tool-usage guide of the mcp-integration skill, part of Anthropic's plugin-dev toolkit for Claude Code. It sets a good message about a failed Model Context Protocol (MCP) call against a poor one. The good example says what failed and lists things the user can check:

```
❌ "Could not create task. Please check:
   1. You're logged into Asana
   2. You have access to workspace 'Engineering'
   3. The project 'Q1 Goals' exists"
```

The poor example only passes along a raw 403 code.